Nothing that an earlier stream delivered is trusted when the TypeScript reference custom tool loop connects to a Claude Managed Agents (beta) session. It wipes its seen events, calls and states, then replays every event in the session's history, and it exits immediately when that history shows the last turn finished. Two steps come before the replay. The live stream is opened with `sessions.events.stream(session.id)` to leave no gap, and a `"terminated"` status from `sessions.retrieve(session.id)` stops everything. The replay itself iterates `sessions.events.list(session.id)`.